Leaving the `scope` field out of the `managedMcpServers` entry does not leave Claude Desktop's local Microsoft 365 connector without permissions to ask for. When the user signs in, the connector asks for `User.Read`, the mail scopes `Mail.Read` and `Mail.Read.Shared`, the calendar scopes `Calendars.Read` and `Calendars.Read.Shared`, then `Files.Read.All`, `Sites.Read.All`, `Chat.Read`, `OnlineMeetings.Read`, and `offline_access`. This default group of ten Microsoft Graph scopes is called the standard read set.